**Running an experiment where I vary `reasoning_effort` across Claude calls made with the OpenAI SDK. All of them succeed. Is my experiment valid?**

No. The Claude API's OpenAI SDK compatibility layer ignores `reasoning_effort`, so the values you varied had no effect on the requests. The calls succeed because an ignored field raises no error.

This goes beyond one parameter. Some unsupported inputs return a 400 error through the layer, for example an `input_audio` content part or a `response_format` of `json_object`. Most other unsupported fields are ignored silently. A successful response therefore doesn't show that every field you sent was applied. Before building an experiment around a request field, confirm how the compatibility layer treats that particular field.